Gareth has delayed his charity's Claude Enterprise launch by two weeks because he is afraid of locking in the wrong monthly limits. He keeps reworking the spreadsheet, believing that whatever he enters first is what the organization must live with.

Spend caps in Claude Enterprise are not a one-time commitment. The organization ceiling (the monthly total), the group caps (per-member limits that a group's members inherit) and any per-member overrides (individual limits) are set in organization settings, and they can be changed freely. Each change applies from that point on.

Gareth can enter his opening numbers now, review real usage after the first month, and adjust them in organization settings. Being easy to change doesn't remove the need for agreement: anything that would move a group cap or the ceiling is the budget owner's call, with the usage history attached.